**My catch block checks `error.message.includes("rate")` to spot rate limits from the Claude API in TypeScript. Is that fine?**

Replace it. The Claude API TypeScript SDK (`@anthropic-ai/sdk`) throws typed exception classes, and the class is what tells you which kind of failure occurred. Never identify an error by matching strings in its message. Test the caught value with `instanceof` instead:

```typescript
import Anthropic from "@anthropic-ai/sdk";

const client = new Anthropic();

try {
  await client.messages.create({
    model: "claude-opus-5-6",
    max_tokens: 16000,
    messages: [{ role: "user", content: "What is the capital of France?" }],
  });
} catch (error) {
  if (error instanceof Anthropic.RateLimitError) {
    console.error("Rate limited - retry later");
  }
}
```

Reading `error.message` is still reasonable for logging, as long as the branching decision comes from the class.